A database developer on a Mac runs his test suite in a sandbox. The tests need to reach the database already running on the same machine, and he does not want them to open servers of their own.

Anthropic Sandbox Runtime (srt) has a macOS-only setting for this, `network.allowLocalPorts`. It lists ports on `localhost` that sandboxed commands may connect to directly, and it grants no binding or accepting.

```json
{
  "network": {
    "allowedDomains": [],
    "deniedDomains": [],
    "allowLocalPorts": [5432]
  }
}
```

He should check what is listening on each port that he lists. Whatever listens there runs outside the sandbox, so a local proxy on such a port carries traffic past the allowlist. The broader alternative, `network.allowLocalBinding`, would on macOS permit binding and accepting on any local port and connecting to `localhost` on any port.